Priya, a fund accountant, is adding a list of on-chain wallets to Tres Finance. A colleague typed the blockchain names by hand, and one of them is misspelled. She wonders whether that row will be rejected or quietly assigned to the wrong chain.

The tres-wallets-upload skill in the TRES Finance plugin for Claude Code has a rule for an unknown network name. TRES has an enum called `ParentPlatform`, a fixed list of accepted platform values. The skill tells Claude to do three things with the unrecognised name: fuzzy-match it to the nearest `ParentPlatform` enum value, show a warning banner, and ask the user to confirm the match.

Fuzzy matching means finding the closest value when no exact one exists, so the result is a proposal. Priya sees the warning banner, checks the suggested network against what her colleague meant, and confirms it herself.